**One rendering pattern for Zoom webcam frames and shared screens**

Capturing a shared screen, window or app with the Zoom Meeting SDK on Windows follows the same pattern as capturing webcam video. The partner-built Zoom plugin (anthropics/knowledge-work-plugins) shows that the subscription type changes, from `RAW_DATA_TYPE_VIDEO` for the webcam to `RAW_DATA_TYPE_SHARE` for shared content, while the interfaces do not. In both cases the work goes through `IZoomSDKRenderer` and an app-supplied implementation of `IZoomSDKRendererDelegate`.

```cpp
class ZoomSDKShareRendererDelegate : public ZOOMSDK::IZoomSDKRendererDelegate {
public:
    virtual void onRawDataFrameReceived(ZOOMSDK::YUVRawDataI420* data) override;
    // ...other overrides...
};
```